**Questions and answers on governing a company-wide Claude rollout at Smartsheet**

Smartsheet, a work management software company, gave every employee access to Claude Enterprise in early 2026. These answers draw on what its executives said in the Smartsheet case study on claude.com.

**How did Smartsheet apply its existing controls to Claude?**
It routes Claude through Amazon Bedrock. Ravi Soin, Chief Information & Security Officer, explained: "Routing through Amazon Bedrock meant Claude inherited our existing controls: auditability, data residency, and the access policy as code our enterprise customers already rely on." He credited that inheritance with making a company-wide rollout something the company could stand behind.

**How does it see what AI usage produces in engineering?**
Through reporting it built for the purpose. Drew Garner, SVP of AI & Data Platform, described it as "dedicated reporting that links token usage to code written, PRs merged, and code deployed—the full cycle." PRs are pull requests. Garner said the reports let Smartsheet spot patterns that are working and pass them around the organization.

**How quickly did employees take it up?**
Smartsheet launched Claude Enterprise across the company on the day of its fiscal year kickoff. On Day 1, 272 employees finished training. Within 2.5 weeks, 49% of employees were active users.

**What was the company working on next?**
Smartsheet said it was increasing its internal connectors from five to more than 20 and moving its MCP (Model Context Protocol) server toward parity with what users can do in the product itself. Agent-first workflows were being deepened across 52 engineering teams. Soin named the aim as "every corporate system, reachable through Claude," with MCP as the route.